A parking-garage operator's assistant finished a gate-repair ticket, and afterwards the technician added a note that the barrier arm still sticks. Sending the note as another answer to the closed call produced `was sent after the call ended`, so the developer deleted it. The request now succeeds, but the note isn't in the conversation at all.

That outcome is expected on the Messages API. The async tool call had a running result and then a final one, and it accepts nothing further, so dropping the extra `tool_result` is the correct fix. Claude doesn't receive output that is dropped. If Claude still needs it, a later tool call can return it, for example a call to a custom tool that reports the ticket's status. The same route serves for content removed to fix related 400 errors, such as `cannot be mixed with other content`.